**`routes` and `servers` keys on Docker Compose**

`routes` and `servers` are the two keys to edit when adding a route to a Docker Compose deployment of a Claude Enterprise MCP tunnel. They live in different files. `routes`, in `config/mcp-proxy.yaml`, maps the name to the internal URL:

```yaml
routes:
  docs: http://docs-mcp.example.corp:8080
```

`servers`, in `config/tunnel-client.yaml`, lists the same name:

```yaml
servers:
  - name: docs
```

Any proxy setting that has to change for the new server is edited in `config/mcp-proxy.yaml` too.